A backend engineer is launching a new booking service. It needs its own credential for the email platform, the credential from a retired prototype should go away, and his server should be notified when email events happen.

Both jobs fall within the Resend connector in the Claude marketplace. For API keys, it can create, list and remove them. For webhooks, which Resend uses for event notifications, it can create, list, get, update and remove them. The engineer asks his AI agent to list the existing Resend API keys, remove the prototype's key, and create a new one with `create-api-key`. Next he has it set up notifications with `create-webhook`. Resend lists get and update among the webhook actions, while its API key actions are create, list and remove.